**Q: Checking my understanding of the single-agent-loop-kit: once a hard limit is enforced in a tool, I can still describe it in the skill. Is that correct?**

A: Yes, that is correct. When Anthropic's single-agent-loop-kit folds a subagent into the main agent, a hard limit from the subagent's prompt, such as a policy check, an approval rule or "never do X unless Y", moves into the tool, which enforces it. The skill, meaning the instructions the main agent loads for that domain, can still explain the rule. The purpose of that explanation is to let the agent explain an outcome to the user. For example, if a tool declines to create a return because the return window has passed, an agent whose skill describes the window can tell the user why.